**What the intruder may have copied**

An e-learning company's quiz-grading agent ran a malicious script on self-hosted Claude Managed Agents. The team paused the agent, stopped its sandbox and force-stopped the session's entry in the environment's queue. They are about to close the incident.

One step is left: revoke and replace each credential that the sandbox could read. The test is whether a secret was readable from the sandbox, so the team lists everything within its reach. One example is the environment key of a worker that polls for work.

The server API key deserves particular attention, because code that has it can unpause agents. If that key was readable, the pause that the team applied at the start can be reversed by whoever holds it.

Revoking has a limit as well. Event streams opened with a leaked key or worker token can stay open until the servers restart, and a restart erases a server with no database.